Jobs in a video-captioning pipeline are redelivered when a worker seems slow. Sometimes the first worker is still waiting on Claude when a second worker picks up the same job and sends the same turn. The second gets a 400 with `error_code` `thread_continue_in_flight`. The pipeline's agent loop uses message threads, the Claude Messages API beta (`thread` field, `message-threads-2026-08-12` header on every request), and this code means another request on the thread is still running. Two ways forward exist. The second worker can wait for the other request to finish and continue from that request's response `id`, placing it in `previous_message_id`. Or, if the first worker has died and its result will never be seen, the second can replay the full conversation, with `system` and `tools`, in a new request with `"thread": {"type": "create"}`. The rejected request used no tokens.